**Q: If we step down from Claude Mythos 5.2 to something cheaper or quicker, do we give up context length?**

No. Each option keeps a 1M-token context window and a 128K-token maximum output, while price and latency vary:

| Model | Input / output per million tokens | Latency |
| :-- | :-- | :-- |
| Claude Mythos 5.2 (verified organizations only) | $8 / $40 | Moderate |
| Claude Opus 5.6 | $4 / $20 | Moderate |
| Claude Sonnet 5.6 | $2 / $10 | Fast |
| Claude Haiku 5.5 | From $0.10 / $0.50 | Fastest |

Claude Opus 5.6 halves the price at the same latency rating. The ratings are comparative within the current lineup, and the latency you actually see depends on prompt length, output length and thinking effort.